**Does Anthropic trim expired records out of an S3 object?**

*Long-time S3 user here. With EFS on Claude Platform, I pictured Anthropic rewriting objects to strip out whichever sealed data has expired. Is that how deletion works?*

Deletion operates on whole objects. Under Enterprise Frontier Safeguards (EFS, in beta) on Claude Platform, Anthropic deletes an object of Sealed Safety Data from your Amazon S3 bucket once all of its contents are past the retention period. Sealed Safety Data is prompts, responses, and model reasoning, encrypted in Anthropic's format, and the retention period is up to 28 days after the request is sent.

So the test applies to everything in the object: while any part is still within the period, the condition for deleting it isn't met. Old versions and some objects stay longer. You don't set up cleanup yourself.